Pressed for time, a shop owner who acts as her own estimator has already agreed to bid on a job. She types "same as last time" and expects a price in the next reply.

The `rfq-to-quote` skill in Anthropic's Claude for Manufacturing plugin tells Claude not to give one yet. No hour or price is computed for a line until the estimator's yes at Gate 3 (step 8, the design confirmation), or an override the estimator gives and the record keeps. Her yes at Gate 2, the bid/no-bid decision, does not count, and neither does "same as last time." The turn that shows her the operation list does not also price it. Once she confirms, the yes is recorded with its lines and revision in the intake form's `gates_passed`. It does not carry to a later drawing revision.